**Insecure designs can reach implementers before expert review**

An implementer adopting an early-stage Model Context Protocol (MCP) extension should know that its latest changes may not have been read by a person with security expertise. At the Experimental and Beta stages, the extension's own maintainers approve each iteration, and Core Maintainers do not review it. A flawed design can therefore be built into software first and examined later. This warning appears among the security implications of SEP-3392, Extension Lifecycle, created on 2026-09-25.